**Q: I'm about to start my first long-running agent. What would the Outtake team tell me to do before and during the early build?**

Two of their best practices, listed in Anthropic's July 22, 2026 article on the Claude-based Recon Agent, apply here. The first is "Be the agent first." Run the real task yourself and pull domain expertise from customers and design partners, so that you have a fixed standard of "good" to hold every later iteration against. Outtake's engineers did this by running real cyber investigations before building anything. The second concerns complexity: find the simplest working version, automate piece by piece, and add complexity only when results justify it. The team calls this the same discipline as traditional software.